**Advisor tool availability: questions and answers**

**What is the advisor tool?** It is a Claude Platform feature that pairs a faster, cheaper executor model with a higher-intelligence advisor model. Partway through generating, the executor can ask for strategic guidance. The advisor reads the conversation and returns a plan or course correction, and the executor then proceeds with the task.

**Is it generally available?** No, it is in beta. Requests need the beta header `advisor-tool-2026-03-01`.

**Which platforms offer it?** The beta runs on the Claude API, Claude Platform on AWS, and Claude Models on Google Cloud (Anthropic managed).

**Which models are supported?** Nineteen model IDs are supported:

- The Fable models are `claude-fable-5-2`, `claude-fable-5-1` and `claude-fable-5`.
- The Mythos models are `claude-mythos-5-2`, `claude-mythos-5-1`, `claude-mythos-5` and `claude-mythos-preview`.
- The Opus models are `claude-opus-5-6`, `claude-opus-5-5`, `claude-opus-5`, `claude-opus-4-8`, `claude-opus-4-7` and `claude-opus-4-6`.
- The Sonnet models are `claude-sonnet-5-6`, `claude-sonnet-5-5`, `claude-sonnet-5` and `claude-sonnet-4-6`.
- The Haiku models are `claude-haiku-5-5` and `claude-haiku-4-5-20251001`.

**Can any two of them be combined?** The executor and the advisor have to form a valid pair, so appearing on the list does not settle whether a given combination works.

**How is it switched on?** The method depends on the product. A Messages API request adds a tool of type `advisor_20260301` to `tools`, while a Managed Agents agent sets `advisor` in its `multiagent` block.

**What is its data retention status?** The tool is eligible for zero data retention (ZDR), though restrictions apply to Covered Models. Advisor output comes back in the API response, and nothing is kept server-side afterward.